**The check-in after a fold: Found, Recommend, Need**

The check-in that follows a fold in Anthropic's single-agent-loop-kit uses the `SKILL.md` layout of Found, Recommend and Need. A fold turns a subagent into a skill and tools in the main agent. Found covers the comparison table, the with-and-without-skill result, every task that changed with its cause from the trace, any task whose route changed, edits to the main agent's prompt, and anything skipped. Recommend gives keep, fix, revert, or more reps when the result is unclear, with the reason. It also names the next worklist item with its token estimate from the baseline (`estimate.py`), shown next to what this run used.